# Forum thread: "My sed one-liner mangles Claude's output"

**Question.** My bash script calls the Claude Messages API through cURL with `claude-opus-5-6`, no streaming, and uses `sed` to cut out the reply text. Short answers come through. When I ask for a dialogue with quoted speech, I get fragments. What regex should I use?

**Accepted answer.** No regex is the right fix. Neither `sed` nor `grep` should parse this response, because JSON strings can hold any character, and regex parsing fails on quotes, escapes and multi-line content. Use `jq`, which extracts fields from JSON.

Capture the reply a single time, then query the variable:

```bash
response=$(curl -s https://api.anthropic.com/v1/messages \
  -H "Content-Type: application/json" \
  -H "x-api-key: $ANTHROPIC_API_KEY" \
  -H "anthropic-version: 2026-10-21" \
  -d '{"model":"claude-opus-5-6","max_tokens":16000,"messages":[{"role":"user","content":"Write a short dialogue"}]}')

# Every text block
echo "$response" | jq -r '.content[] | select(.type == "text") | .text'

# Only the first text block
echo "$response" | jq -r 'first(.content[] | select(.type == "text")).text'
```

**Follow-up.** Why the `select`, and which of the two do I want?

**Reply.** `content` is an array of blocks, each with a `type`, so both filters pick blocks by that field. The upper filter prints the text of all text blocks and passes over blocks of any other type. The lower one gives you the first text block alone. For the whole dialogue, take the upper one. Keep `-r` on both, because it strips the JSON quotes from what `jq` prints.